Kenji, a junior Go developer, sees two IDs in a URL and passes both as string arguments when fetching one credential. The compiler reports too many arguments.

He is calling the beta Claude Tag bundle methods in the Anthropic Go SDK, where each method on `Credentials`, `Domains` and `Targets` takes exactly one positional ID. `New` and `List` take `bundleID`, the ID of the bundle. The single-item methods, meaning `Get`, `Delete` and `Update` where it exists (`Targets` has none), take only `credentialID`, `domainID` or `targetID` plus a params struct. This holds even though a path such as `/v1/organizations/claude_tag/bundles/{bundle_id}/credentials/{credential_id}` also contains `{bundle_id}`.

```go
var list anthropic.BetaOrganizationClaudeTagBundleCredentialListParams
page, err := client.Beta.Organization.ClaudeTag.Bundles.Credentials.List(ctx, bundleID, list)

var get anthropic.BetaOrganizationClaudeTagBundleCredentialGetParams
one, err := client.Beta.Organization.ClaudeTag.Bundles.Credentials.Get(ctx, credentialID, get)
```

With `client` as his SDK client, Kenji removes the extra string from the `Get` call.